An admin looking in the Claude Console for a switch that disables models for Claude Code won't find one, since the Console has no such control. Disabling models in the claude.ai admin console is limited to Claude Enterprise plans. Every other organization, including one whose members authenticate through the Anthropic API, limits models through managed settings: `availableModels` lists the permitted models, and `enforceAvailableModels` makes that list cover the Default option too.